**A conversation about live previews with Claude tool streaming (Python SDK)**

Noor was building an editor that shows a file while `claude-opus-5-6` writes it through a `make_file` tool. She had set `eager_input_streaming` to `True`, enabling fine-grained tool streaming, so fragments reached her from the start of the parameter.

"I want to display every fragment," she said, "so I suppose I have to write my own accumulator."

Tomas said that one did not follow from the other. Reacting to fragments and assembling them are separate jobs. He showed her the body of a `with client.messages.stream(...) as stream:` block:

```python
for event in stream:
    if event.type == "input_json":
        print(event.partial_json, end="", flush=True)
final_message = stream.get_final_message()

for block in final_message.content:
    if block.type == "tool_use":
        print(f"Complete tool input: {block.input}")
```

"The first loop only reacts," he said. "Assembly is left to the SDK. Where an Anthropic SDK provides an accumulator helper, it joins the `partial_json` strings for you."

"When would I do it by hand?"

"When your SDK lacks a helper, or when you want full control over how the input is assembled."

Noor raised something from her raw event log. The `tool_use` block began with `input: {}`, an object, yet everything afterward was a string. She wondered whether it was a bug.

Tomas explained that the mismatch is intended. The empty object marks the slot in the content array, while the delta strings build the real value. He added one caution: with fine-grained streaming the API does not validate those strings first, so what she received might be partial or invalid JSON.